Declaring an MCP (Model Context Protocol) server on a Claude Managed Agents agent is one half of the setup; the other half hands the server's tools to the agent. That second half is an item in `tools` that repeats the name given under `mcp_servers`. With the beta TypeScript method `client.beta.agents.create`, the item has type `mcp_toolset` and carries the name in `mcp_server_name`.

```typescript
const serverName = "docs-search";

const agent = await client.beta.agents.create({
  name: "Docs Agent",
  model: "claude-opus-5-6",
  mcp_servers: [
    { type: "url", name: serverName, url: "https://docs-mcp.example.com/sse" },
  ],
  tools: [{ type: "mcp_toolset", mcp_server_name: serverName }],
});
```